Halfway through a chat with a home-renovation planning assistant, a customer sends a second contractor quote. The app's current workaround is to throw away the conversation and start over with both files, which loses the discussion so far.

Starting over is unnecessary in Claude Managed Agents, a beta API, because an open session accepts additional files. A file attached to a session is called a resource. After uploading the quote with `client.beta.files.upload`, which returns `file`, Ruby SDK code adds it to the existing session:

```ruby
resource = client.beta.sessions.resources.add(
  session.id,
  type: "file",
  file_id: file.id
)
puts resource.id # "sesrsc_01ABC..."
```

The session ID comes first as a positional argument, followed by the keywords `type` and `file_id`. The returned resource has an ID of its own, prefixed `sesrsc_`. That resource ID is the value to keep if the app later detaches the file from the session.